**Q: What decides whether Claude can send mail or change things for someone through the remote M365 connector? And which app do I look for in Entra?**

Scope approval decides it. With the remote Microsoft 365 connector for Claude Desktop on 3P, Claude can take a write action for a user once the matching write scope, a Microsoft Graph permission such as `Mail.Send`, is approved for that user on the Anthropic connector app.

The Microsoft Entra admin center lists that app under **Enterprise applications** with the name **M365 MCP Server for Claude**. Its **Permissions** page shows which scopes your tenant has approved. This applies to the connector service at `microsoft365.mcp.claude.com`; for FedRAMP or GovCloud write actions, contact your Anthropic representative.